A QA engineer for a hotel concierge bot wants a regression suite to run each time a colleague ships a revised agent definition. Today she relies on people remembering to tell her.

Claude Managed Agents webhooks (beta, on the Claude API and Claude Platform on AWS) include four events for the lifecycle of agent resources in a workspace: `agent.created`, `agent.updated`, `agent.archived` and `agent.deleted`. They are separate from the agent events delivered on a session's event stream.

The trigger she needs is `agent.updated`, which fires when a new version of the agent is published. An update that creates no new version sends nothing, so the event is not a record of every edit. Her handler fetches the agent with a `GET` call and starts the suite. For `agent.deleted` there is nothing left to fetch.